**`convert_units`: one Claude Agent SDK tool for three kinds of request**

`convert_units` is an example custom tool that converts length, temperature and weight. Its `unit_type` parameter is an enum, a field limited to fixed values, and Claude picks the unit type and the units from the user's request. All three prompts below are served by this same tool.

```typescript
// schema field in the TypeScript SDK
unit_type: z.enum(["length", "temperature", "weight"]).describe("Category of unit")
```

```typescript
const prompts = [
  "Convert 100 kilometers to miles.",
  "What is 72°F in Celsius?",
  "How many pounds is 5 kilograms?"
];
```